`anthropic_beta` is an array in the request body of Amazon Bedrock's InvokeModel API, and it lists the betas that a Claude request uses. InvokeModel reads betas from this array and not from a header. The rule covers the Anthropic SDK and the `ant` CLI on the `bedrock-runtime` endpoint, because InvokeModel is the API that both of them call there.